The Autodesk Product Help MCP Server is characterized in its Claude marketplace listing as "a secure, read-only interface." Through it, AI tools can do three things with trusted Autodesk help content: search it, navigate it, and retrieve it. The server sits behind the Autodesk Product Help plugin on claude.com.